"The chief of staff agent" is a Claude Cookbook notebook, published on September 12, 2025, that teaches multi-agent systems with the Claude Agent SDK in Python. It covers subagents, hooks, output styles and plan mode. Its running example is an AI Chief of Staff for a 50-person startup that has just raised a $10M Series A. The finished agent coordinates specialized subagents for different domains, aggregates insights from multiple sources, and delivers executive summaries with actionable recommendations.